Two greenhouse-monitoring servers were switched to signing in with identity-provider tokens on the same day. One keeps sending its old API key. The other, where an operator wrote `ANTHROPIC_API_KEY=""` to disable the key, fails authentication altogether.

Both symptoms come from credential precedence in the Anthropic SDK. Workload Identity Federation (WIF), which exchanges an identity provider's JWT for a short-lived Claude API token, loses to `ANTHROPIC_API_KEY` or `ANTHROPIC_AUTH_TOKEN` when either is set, so the first server never federates. On the second, the variable is still exported, and an empty value can win its precedence slot, leaving the SDK with an empty credential. Blanking a variable with `VAR=""` is therefore not a removal. Delete it from the environment with `unset VAR`:

```bash
unset ANTHROPIC_API_KEY
unset ANTHROPIC_AUTH_TOKEN
```